The Accessibility criterion in Claude Academy's lesson "Discernment for user experience" asks whether an AI-built interface passes three kinds of checks: color contrast, screen reader and keyboard navigation. It is one of four criteria that learners in the "AI Fluency for Builders" course use on a clinic app rebuilt with AI. The same lesson warns that AI does not get accessibility right by default.